A parcel-tracking assistant written in Python runs the lookup that Claude requested and now holds a delivery date. The developer's first idea is to paste the date into the chat as though the customer had typed it.

The Claude API has a specific shape for client-side tool results, and it links each answer to its request. Two messages are appended in order. First comes Claude's full response content, including the `tool_use` block that asked for the tool, as an assistant turn. Next comes a user turn holding a `tool_result` block.

```python
messages.append(
    {"role": "assistant", "content": response_message.content}
)
messages.append(
    {
        "role": "user",
        "content": [
            {
                "type": "tool_result",
                "tool_use_id": tool_use_id,
                "content": f"{result}",
            }
        ],
    }
)
```

`messages` is the conversation history, `response_message` is Claude's response, and `result` is the lookup's output. `tool_use_id` takes the `id` of that `tool_use` block.